Agent configurations are a sub-feature of Claude Managed Agents (beta): each one is a reusable, versioned bundle of model, system prompt, tools, MCP servers and skills. They are not eligible for HIPAA. The reason is scope, since the HIPAA ineligibility of Managed Agents applies to all of its sub-features and agent configurations are among them. The `/v1/agents` endpoint is one of the endpoints that this status covers.